**`claude plugin marketplace list`**

`claude plugin marketplace list` is the Claude Code shell command that shows every plugin marketplace you've added, together with where each one comes from. Its text output starts with `Configured marketplaces:` and includes one `Source:` line per marketplace. When you haven't added any, it prints `No marketplaces configured`.

```bash
claude plugin marketplace list [options]
```